The more-than-one-server case is where an unprefixed tool name is most likely to cause trouble for an Agent Skill. If a BigQuery server and a GitHub server are both available over MCP (Model Context Protocol), an instruction that gives only `bigquery_schema` doesn't say which server holds the tool, and Claude might not find it. The Skill fixes this by stating the server first and the tool second, joined by a colon. For retrieving table schemas from the `BigQuery` server, the full reference is `BigQuery:bigquery_schema`.